**Sending and listing Zoom Team Chat messages**

An integration that needs to send a Zoom Team Chat message makes a POST request to `/chat/users/{userId}/messages`. Zoom's OpenAPI document names that operation `sendaChatMessage`, with a lowercase "a" after "send". Reading a user's chat messages takes a GET request to the identical path, named `getChatMessages`. The Zoom plugin for Claude in anthropics/knowledge-work-plugins records both in its `team-chat.md` reference and advises checking the API Hub operation page for the exact scopes before implementation.